Applying a design change to a live B12 website means working inside the B12 editor, and Claude can do that work itself through its browser access in Claude Cowork. The actions available to Claude there include taking screenshots, scrolling, clicking, and typing straight into the editor. This way of editing and improving a live site comes from the `b12-website-editor` skill, which ships in the B12 plugin listed in the Claude marketplace on claude.com.